One new branch at the commit you have checked out is what a branchless repository needs before Claude Code can upload it for an ultrareview. Run `git checkout -b <name>`, then start the review again with `/code-review ultra` or `claude ultrareview`. The branch gives Claude Code a ref, which it requires in order to bundle the repository. This is the remedy for the refusal that begins `Your checkout has no branches (detached HEAD only)`.